The head of a support team wants every incoming case connected to the person who reported it, the business they work for and any sale it might affect. HubSpot stores such cases as tickets, and each connection needs a built-in association type ID, the number that identifies a kind of link. The API reference of the HubSpot plugin in anthropics/claude-tag-plugins lists these for tickets, with a different ID for each direction:

- ticket → contact: 16; contact → ticket: 15
- ticket → company: 339 (primary: 26); company → ticket: 340 (primary: 25)
- ticket → deal: 28; deal → ticket: 27

Working from the ticket side, the team uses 16 for the reporter, 26 for the primary company and 28 for the deal. A misremembered ID silently links the wrong records, so when in doubt the values should be confirmed live from `GET /crm/v4/associations/{from}/{to}/labels`.